**"Save for next time"**

"Save for next time" is the option a user selects to create a saved login for Claude's browser tasks. The user chooses it while signing in to a site during a browser task, and on later visits Claude's cloud browser can sign in to that site for them. Anthropic's Dec 18, 2026 changelog entry for this beta feature warns that some logins can't be saved, and it names many banks and single sign-on providers among them.